Claude Security, in the beta version that Anthropic announced on October 21, 2026, no longer waits for a person to start a scan. It follows a team's repositories while the code in them changes. According to Anthropic, it also stays on each finding, meaning each issue that a scan reports, until that finding is fixed.